**Q: We still owe money on our Claude Console org. Can I delete it now and settle up afterwards?**

No, payment comes first. A Claude Console organization with an outstanding balance can't be deleted until that balance is paid. If a Console Admin starts the deletion while money is owed, a message appears during the deletion flow that prompts them to pay and routes them to the Billing page (platform.claude.com/settings/billing). Pay the outstanding balance, and then you can move forward with deleting the organization. Before you complete it, remember that the deletion affects all members of the organization and can't be reversed after seven days.